An IT lead at a university research lab has shortlisted two products for funneling the lab's Claude Code requests through one server, and he wants to draft the launch plan before the final choice is made.

He can, because rolling out an LLM gateway (a service between Claude Code and the model provider) follows the same four steps whichever product is chosen:

1. Deploy the gateway, following its own documentation, and give it the provider credential so it can authenticate the requests it forwards.
2. Issue each developer a gateway credential, which attributes usage to that developer and makes offboarding a single revocation.
3. Distribute the base URL and a credential through a managed settings file and secrets tooling. Without settings distribution, developers set the variables themselves.
4. Have each developer check for the configuration in Claude Code, so distribution problems surface before they depend on the gateway.